**Q:** Our Inference hooks endpoint stopped receiving API key traffic and Slack conversations after a settings change. What should I check?

**A:** Check `rbac_inclusion_enabled` on the `inference_hooks_config_updated` activity in the Claude Compliance API feed (`GET /v1/compliance/activities`). It records whether Inference hooks apply only to members whose role grants the Inference hooks inspection permission.

When it is on, three kinds of request are not sent to the organization's endpoint: requests from members whose roles lack that permission, requests not tied to a member (such as those made with an API key), and requests from Claude in Slack conversations. That matches what you describe. A `null` value means that the setting is off, either because nothing has been saved for it or because it is not available to the organization.